# Worked example: a 403 in a channel that has a `*` entry

An admin has connected an AWS role to Claude Tag through federated agent access, and the bundle that holds the connection applies to the whole workspace. In one channel, Claude reports 403 from S3, although the role already has the permission.

The admin works through the causes that apply when the permission is in place. Nobody revoked the role's sessions. No bucket policy, permissions boundary, or service control policy denies the action. The remaining possibility is that Claude's requests carry no token.

The channel turns out to have an allowed domain entry of `*`. Such an entry attaches no credential, and Agent Proxy uses it instead of a federated connection, for the requests it allows, when the entry's scope is narrower than the connection's or when both share a scope and the entry is older. Here the entry is at the channel and the connection is at the workspace, so the entry is used.

The team needs `*` for other hosts, so the admin keeps it:

1. Apply the connection's bundle at the channel, which is the entry's scope. A narrower scope also qualifies, and a bundle arriving through a channel rule counts as applied at the channel.
2. Remove the `*` entry and add it again with the same settings, so that the connection is now the older one.

Had no domain entry covered the host, the next check would have been the connection's **Allowed hosts**, **Methods**, and **Path prefixes**. A request that the connection doesn't cover also leaves with no token when the channel's environment allows the host.